# Code review: a thinking-off setting copied from Claude Opus 5 to Claude Sonnet 5.5

A pull request moves a tool-using support agent on the Claude API from Claude Opus 5 to Claude Sonnet 5.5. The agent runs with thinking (up-front reasoning) turned off, and its system prompt includes the line "Do not think before replying." The changed JSON request fields are:

```json
{
  "model": "claude-sonnet-5-5",
  "thinking": {"type": "disabled"},
  "output_config": {"effort": "high"}
}
```

**Comment 1: the thinking type will be rejected.** Claude Opus 5 and Claude Haiku 5.5 take `"disabled"`, but Claude Sonnet 5.5 takes `"between_tools"` in its place. As written, the request gets a 400 error whose message starts with `To turn thinking off on this model, send "thinking": {"type": "between_tools"} instead of {"type": "disabled"}`. The corrected fields are:

```json
{
  "model": "claude-sonnet-5-5",
  "thinking": {"type": "between_tools"},
  "output_config": {"effort": "high"}
}
```

**Comment 2: effort is fine, but it is at the limit.** All three models allow thinking off only at `high` effort or lower, so this value should not be raised.

**Comment 3: keep the `thinking` blocks.** Under `"between_tools"`, Claude Sonnet 5.5 does no thinking before it responds, yet it still writes short notes between tool calls. These progress updates are delivered as `thinking` blocks containing summary text. The agent loop should return them unmodified along with the rest of the turn.

**Comment 4: delete the prompt line.** Telling the model not to think makes `<thinking>` and other internal tags more likely in the text. That is true for Claude Opus 5 with thinking off and for Claude Sonnet 5.5 with `"between_tools"`.